**Worked Example: Matching Inspection Questions to PanOS MCP Tools**

Suppose a network administrator wants to review a Palo Alto Networks PA-Series firewall without changing anything. PanOS MCP, a Claude marketplace plugin that controls PA-Series firewalls and Panorama with AI, is a candidate, because its listing says it supports read-only inspection alongside staged commits. The administrator can match each question to a listed tool by name.

The first questions concern the device itself. For general details the matching name is `get_firewall_info`, and for resources it is `get_system_resources`. Sessions correspond to `get_active_sessions`, and HA status corresponds to `get_ha_status`.

Policy comes second. The administrator starts from `get_security_rules`, then looks at profiles through `get_security_profiles` and at their groupings through `get_security_profile_groups`. Three more specialised names round out this stage: `get_pbf_rules` for PBF rules, `get_dos_profiles` for DoS profiles and `get_qos_rules` for QoS rules.

The third stage turns to objects, one of the areas that the listing names. Address questions map to `get_address_objects` and `get_address_groups`. Service questions map to `get_service_objects` and `get_service_groups`.

This review draws on 14 tools in total: four for the device, six for rules and profiles, and four for objects. Every one of those names begins with `get_`.